After a server restart, a wedding-planning service has lost its in-memory record of which seating charts and vendor quotes were attached to a couple's ongoing agent session. The on-call developer knows only the session ID.

Claude Managed Agents (beta, header `managed-agents-2026-04-01`) can report the attachments itself. A session's resources, including its mounted files, are returned by `GET /v1/sessions/{session_id}/resources`. The Python version reads:

```python
listed = client.beta.sessions.resources.list(session.id)
for entry in listed.data:
    print(entry.id, entry.type)
```

Every entry in `listed.data` carries an `id` and a `type`. The `id` is the resource ID, the same value that was returned when the resource was added, and it is the one needed to delete the resource. For a quick check from a terminal, the CLI command is `ant beta:sessions:resources list`.